**Simulating the moment after `/clear`**

Users of Sofia's Claude Code mod report that its pane looks wrong after they run `/clear`. She reproduces it by starting a session, using the mod, clearing and looking, and she would rather have a test.

The starting point of every mod test already matches that moment: each `$.state` value is at its default, which is how `/clear` leaves them. So the test skips `session.start`, fires `classic.SessionStart` with `source: 'clear'`, and then checks what the mod draws.

```typescript
// Stub: answers the event after the mod's hook passes it on with next(e)
on('classic.SessionStart', () => ({}))

await $.classic.SessionStart({ source: 'clear' })
```

These lines go in a `test()` body from `claude-code/testing`. Sofia follows them with `$.ui.mount`, which draws the pane through her `ui.render` hook, and uses the returned handle's `find` method to check the elements. She runs the file with `claude plugin test`.